**`MCP_INSPECTOR_SECRET_KEY_FILE`**

`MCP_INSPECTOR_SECRET_KEY_FILE` holds the path of a file containing the passphrase that encrypts the MCP Inspector's file secret store. Trailing line breaks are removed from the file's content. It is the preferred way to supply the passphrase and suits Docker and Compose secrets. If the file is missing, unreadable or empty, the store refuses to read or write. Every Inspector client (web, CLI, TUI and `mcpdo`) reads this variable.

```bash
MCP_INSPECTOR_SECRET_KEY_FILE=./inspector-passphrase mcp-inspector --web
```